**Shared architecture of the Managed Agents chat quickstarts**

The Chat SDK, assistant-ui, and CopilotKit (AG-UI) quickstarts for Claude Managed Agents (beta) all divide their work the same way. The chat framework renders the chat surface that the user sees. A managed session, meaning a running agent instance within an environment, runs the agent loop server-side. That session has three duties: it holds the transcript, it runs tools in a sandbox, and it streams events. The front end takes those events and renders them.